Using another organization's API key for vault work fails inside a `limited` cloud sandbox. Both vault requests and vault credential requests are affected in the Claude Managed Agents beta, and the call needs to be moved so that it runs outside the sandbox. Enabling `unrestricted` networking is not the fix, since anything in the sandbox could then leave it. A developer can recognize this case by status 403 and the first sentence of the Claude API's message: `The organization that sent this request is not allowed from this sandbox.`